**Preventing a call from running after its hook breaks**

By default in Claude Code's experimental Code Mode, a tool call made from Claude's JavaScript can still run when its `PreToolUse` hook fails in some way other than not finishing. Closing that gap takes a hook of type `command` or `http`, and it takes consistency: wherever several settings files define the hook, all of them should carry the same `onFailure` value. The setting that makes a hook failure stop the call is:

```json
"onFailure": "block"
```